After follow-up messages go out from GoHighLevel, a user may ask whether an SMS arrived, whether the leads answered, or how the follow-ups went overall. The Lead Follow-Up for GoHighLevel plugin from MakeBox answers these questions with a view of delivered messages, failed messages and the leads who wrote back, provided by its skill `check-follow-up-results`.